A quoting lead asks Claude to just drop the finished quote into a file and keep the chat short. She would also like the approval signed with her login name.

The rfq-to-quote skill in Claude for Manufacturing tells Claude otherwise on both points. Every document the skill produces is printed in full in the reply. Saving a copy as Word or Excel is fine, never as `.txt`, but a file in place of the reply is not, because each delimited block and outbound check lives in the reply, and a document only on disk has been neither seen nor checked. The name on an approval is asked for, never taken from the account. Records handed to another skill are saved and summarised, not pasted as raw YAML. These rules follow the plugin's `shared/replies.md`.